Breaking a request apart is the last of three steps, not the first, when the Claude API finds a schema too complex. Begin by limiting strict tool use to the critical tools. Simplify nesting next, and only then divide the tools among separate requests or subagents. Cutting down optional parameters is an added step on Claude 5.5 and earlier models. This sequence answers both the structured outputs complexity limits and the message `Schema is too complex for compilation.`